**If I archive a Claude Managed Agents environment while sessions are still using it, do they get killed?**

They keep going. Archiving an environment in Claude Managed Agents (beta) makes it read-only: existing sessions continue, but new sessions cannot reference it. The operation is ArchiveEnvironment:

```http
POST /v1/environments/{environment_id}/archive
```

The risk lies elsewhere: archiving cannot be undone. No unarchive operation exists, and archived is the terminal state. Before you call it, check that none of your code still creates sessions against that environment ID. The SDK methods are `client.beta.environments.archive` in Python and TypeScript and `client.Beta.Environments.Archive` in Go. Direct HTTP calls need the header `anthropic-beta: managed-agents-2026-04-01`.